**Q: My system prompt for the agent-sdk-workshop support agent basically says "Be helpful." Isn't that good enough? It refunded the customer on T-1050.**

That refund is the bad outcome, and the prompt wording is the cause the exercise is meant to expose. In the customer-support breakout of Anthropic's agent-sdk-workshop, a lazy prompt like "Be helpful" gets a bad refund on T-1050, while "Verify before acting" gets the right answer.

T-1050 is a complaint about a supposed duplicate charge. The customer's account is past-due, so the two charges are almost certainly the overdue payment plus the current month, both legitimate. An agent told to verify first looks up the customer, sees the past-due status and explains the charges. Change your system prompt in that direction and rerun the ticket.